MCP Apps changed how connected tools appear in Claude. Before it arrived, Claude could already connect to a user's tools and take actions on that user's behalf. What MCP Apps added, according to Anthropic's January 26, 2026 announcement, is that those same tools show up as interactive connectors right in the conversation. Anthropic gave the reason as letting users see what is happening and collaborate in real time.